Contract terms can be entered in Claude Code's `modelPricing` managed setting in two forms, separately or together. If the contract lists a per-million-token rate for each model, those rates go in the `overrides` field. If it applies a flat discount, a value below 1 goes in the `multiplier` field. A markup uses the same `multiplier` field with a value above 1 and works only on Claude Code v2.1.271 or later, whereas the setting as a whole needs v2.1.242 or later.